**knock-in-app-ui**

knock-in-app-ui is a skill in the Knock plugin for Claude, which provides skills and MCP tools for building notifications with Knock. The skill gives guidance for implementing Knock in-app UI in a web app. Its focus, according to the plugin's listing in the claude.com marketplace, is on three activities with Knock guides in React: setting them up, rendering them and debugging them.